**One swap, two deployment styles: renaming databases on Kubernetes and Docker Compose**

A backup of self-hosted Claude Managed Agents is first loaded into a separate PostgreSQL database whose name ends in `_restored`. Putting it into service takes two renames. The live database gains the suffix `_upgraded` and remains on disk, and the restored copy inherits the original name, which means existing connection settings still work. Only the way you issue the statements depends on how you deploy.

*Kubernetes.* With the dispatcher, sandbox pods and servers stopped, a database administrator connects to the `postgres` database and runs:

```sql
ALTER DATABASE <database> RENAME TO <database>_upgraded;
ALTER DATABASE <database>_restored RENAME TO <database>;
```

A rename can fail because a database is in use. In that case, close the connections shown in `pg_stat_activity` (a connection pooler's, for example) and rerun whichever statements failed.

*Docker Compose.* Both statements go through the `postgres` container, which sets `$POSTGRES_USER` and `$POSTGRES_DB` itself:

```bash
docker compose exec -T postgres sh -c 'psql -U "$POSTGRES_USER" -d postgres \
    -c "ALTER DATABASE $POSTGRES_DB RENAME TO ${POSTGRES_DB}_upgraded" \
    -c "ALTER DATABASE ${POSTGRES_DB}_restored RENAME TO $POSTGRES_DB"'
```

Both paths finish by rebuilding the statistics that PostgreSQL plans queries with, and this time the target is the restored database under its new name. On Kubernetes, connect to `<database>` as `<role>`, the database and role named in your connection string, and run `ANALYZE;`. Warnings about system tables are safe to ignore. The Docker Compose equivalent is:

```bash
docker compose exec -T postgres sh -c 'psql -U "$POSTGRES_USER" -d "$POSTGRES_DB" -c ANALYZE'
```